**Example files and uncertainty flags in Claude Cowork**

Adding an example and asking Claude to flag uncertainty are two practices for a better research findings draft in Claude Cowork. The example is a doc you like, dropped into the working folder that Claude reads from; Claude matches your structure and voice from it. The uncertainty flag is a line added to the prompt, "flag anything you're not confident about," and it shows you where to look first when you review the draft.